It is mid-afternoon at a marketing agency, and copywriting agents are busy on a self-hosted Claude Managed Agents stack under Docker Compose. A developer has just added a memory limit to the `cma-server` service and wants it applied now.

Recreating the container immediately could interrupt sessions or lose unsaved memories. The developer should wait until sessions are idle and their sandboxes have stopped.

The terminal matters too. It must have no `ANTHROPIC_`, `CMA_`, `SSL_CERT_` or proxy variables set. The command also needs the same `COMPOSE_FILE` value or `-f` options that originally started the stack:

```bash
docker compose up -d --force-recreate cma-server
```

Afterward, `docker compose ps cma-server` should report `healthy`.